**Decision guide: human or agent? The Feature Factory boundary**

Twilio's Michael Carpenter built the Feature Factory with Claude Code to answer one question, as he told Anthropic in a customer Q&A: how to structure AI collaboration so that it produces work you would actually ship. He meant production-ready serverless functions with test coverage, error handling and documentation, not prototypes. His first real decision, made before any business logic was written, concerned boundaries.

Two interfaces were involved. The Twilio CLI is the command-line tool that deploys functions, purchases phone numbers and manages infrastructure. The project's MCP server wraps Twilio APIs as tools for the agent. Carpenter's rule was: "CLI is for humans. MCP is for agents."

| Task | Who handles it under the rule |
|---|---|
| Reading logs | MCP server |
| Sending test messages | MCP server |
| Checking call status | MCP server |
| Validating configurations | MCP server |
| Deploying functions | Human, through the CLI |
| Purchasing phone numbers | Human, through the CLI |
| Managing infrastructure | Human, through the CLI |

**Why the line falls there.** Carpenter's reasoning was that CLI operations cost money, change production state and are hard to reverse. His MCP server therefore never invokes CLI commands.

**A caution about the agent side.** Assigning tasks to an MCP server does not mean the server is running. Carpenter's server failed silently for 35 days, starting the day it was configured. Claude Code would spawn the process, receive EOF (end of file) and move on without any error or warning. The repair he eventually found was 53 lines of TypeScript.